**How long is the walkthrough lesson on MCP sampling?**

*I have a short break between meetings and wanted to squeeze in the walkthrough on sampling from Claude Academy's advanced MCP course. How much time should I set aside, and is it deep into the course?*

Plan on about 15 minutes. "Sampling walkthrough" is lesson 2 of 11 in "Model Context Protocol: Advanced Topics", so it's right near the start. It belongs to the "Core MCP features" section, where each topic lesson is paired with a walkthrough. The lesson before it is "Sampling", the topic lesson that this walkthrough follows, and the lesson after it is "Log and progress notifications".